**Q: Device trial, unexpected harmful effect. How fast does the investigator report it under the template in Anthropic's clinical-trial-protocol skill?**

As soon as possible, and in no event later than 10 working days after the investigator first learns of the effect. That timeline appears in the example text for device protocols under 8.3.6, Serious Adverse Event Reporting, in `FDA-Clinical-Protocol-Template.md`, an asset of the skill in the anthropics/healthcare repository. The study investigator completes an Unanticipated Adverse Device Effect Form and submits it to two recipients: the study sponsor and the reviewing Institutional Review Board (IRB). The wording is example text, offered as a guide to be customized as needed.